**The six-step migration process and whose method it follows**

Anthropic's article "How Anthropic runs large-scale code migrations with Claude Code," dated July 16, 2026, sets out a six-step process for porting a production codebase to a new language with AI agents. The process mostly follows the methodology Jarred Sumner used to move Bun from Zig to Rust, with reviews and gates at each stage. Mike Krieger's Python-to-TypeScript port had a similar overall structure and similar loop workflows. He ran the entire migration end to end, revised the rules and the workflow based on the results, and ran it again, discarding the output each time until the third run.